**`access: "read_write"` and when conflicts are settled**

For a memory store attached with `access: "read_write"`, the worker in a Claude Managed Agents self-hosted sandbox (beta) settles conflicts at its next sync. The worker is the process on your host that downloads the store and uploads the agent's changes. It treats a memory as conflicting when both the store's copy and the sandbox's copy have changed since the previous sync. Deleting a memory counts as changing it, so an edit on one side paired with a deletion on the other is also a conflict.